**Which delete call handles what?**

*I need to remove chats, uploads, and projects for a Claude Enterprise organization through the Compliance API. What are my options, and is there a different one for files in projects?*

Four endpoints cover these resources:

- **Delete chat** removes a chat together with its messages and any files attached to those messages.
- **Delete file** works for chat files and for project files, so project uploads need no endpoint of their own.
- **Delete project document** removes one project document, a plain-text attachment of type `project_doc`, by its ID.
- **Delete project** removes an entire project.

All four need a Compliance Access Key with the `delete:compliance_user_data` scope, and a successful call can't be undone.